A gardening magazine's fact-checking agent should read drafts and search the web, but it has no business rewriting files, and one content-farm site keeps polluting its results. The editor's fix so far is a growing list of pleas in the prompt.

Claude Managed Agents handles both through configuration of `agent_toolset_20260401`. The prebuilt tools can be enabled all at once or set individually with `enabled: true/false`:

```json
{
  "type": "agent_toolset_20260401",
  "default_config": { "enabled": true, "permission_policy": { "type": "auto" } },
  "configs": [
    { "name": "write", "enabled": false },
    { "name": "edit", "enabled": false },
    { "name": "bash", "enabled": false },
    { "name": "web_fetch", "enabled": false },
    { "name": "web_search", "enabled": true }
  ]
}
```

Two further settings restrict the web tools, `web_search` and `web_fetch`: `allowed_domains` and `blocked_domains`. The content farm fits `blocked_domains`. If the magazine settles on a fixed list of references in advance, those sites go in `allowed_domains`, and under `limited` networking in the environment's `allowed_hosts` as well.